**Q: In the oncall-kit sample policy, what happens to findings that aren't bad enough to page? And what if it's a close call?**

Anything below the page tier is appended to `lessons.md`, where it feeds the morning log. That is the rule in the fictional webshop policy at examples/run1-webshop/ONCALL.md in anthropics/oncall-kit. For unclear cases, the policy defers to rule 3 of CLAUDE.md, and the direction depends on the tier: on the page tier, ambiguity resolves toward paging, and on the log tier, it resolves toward the log.